At a translation agency that works only in Python, a developer has eval results for a Claude-based glossary checker and a manager waiting to see them. Her instinct is either to forward the raw JSON or to write a small HTML page by hand.

The claude-api skill's eval workflow rules out both. Results are normally shown through `report.html`, produced by one of the skill's report builders running on `node` or `bun`. When neither runtime is installed, the deliverable becomes a markdown table computed from `results.jsonl`. Its columns are the case, the split, and the per-variant mean of the primary metric over status-ok reps, which are the repetitions that finished with an ok status. These are the same numbers that `trajectory/scores.tsv` would hold. She adds the trace file paths beside the table and still writes no HTML herself.